# Comparison: two ways to call a tunneled MCP server

Once the mcp-tunnels plugin's `/create-docker-mcp-tunnel` command has an Anthropic MCP tunnel running, Claude can reach the private MCP server either from Managed Agents in the Claude Console or from the Messages API. The values below are for the plugin's FastMCP sample server, routed under the subdomain `echo`.

| | Managed Agents (Console) | Messages API |
|---|---|---|
| Starting point | Managed Agents → Sessions → new session | A request to `https://api.anthropic.com/v1/messages` |
| Attaching the server | Create new agent → + MCP Server → select the tunnel | An `mcp_servers` entry and an `mcp_toolset` entry in `tools` |
| Naming the route | Subdomain field: `echo` | Host `<subdomain>.<tunnel-domain>` |
| Naming the path | Path field: `mcp` | Whatever the upstream serves, `/mcp` for FastMCP `streamable-http` |

An API request carries the header `anthropic-beta: mcp-client-2025-11-20` and uses an API key for the workspace in which the tunnel was created. Its two MCP entries look like this, the first in `mcp_servers` and the second in `tools`:

```json
{"type": "url", "name": "echo", "url": "https://echo.<tunnel-domain>/mcp"}
```

```json
{"type": "mcp_toolset", "mcp_server_name": "echo"}
```

The Console route has a visible precondition. A tunnel is missing from the agent picker until its certificate authority (CA) certificate is registered. The user does this on the tunnel detail page under Certificates → Add certificate, by uploading `data/ca.crt` or pasting in its contents, and the status then changes to Active.

Neither method changes how the upstream is secured. Traffic through the tunnel is encrypted, but the tunnel performs no authentication to the MCP server at the far end. Where that server demands its own auth, the user provides it in the same way as for any MCP server.